**Detecting tool use on Amazon Bedrock without stopReason**

Suppose a Python `chat()` helper calls Claude through `client.converse` on Amazon Bedrock and returns only the text and the list of content parts. The caller never sees `stopReason`, the top-level response field that equals `"tool_use"` when Claude wants a tool. The parts list still reveals the request, so the caller can scan it:

```python
text, parts = chat(messages, tools=tools)
tool_requests = [part for part in parts if "toolUse" in part]
```

A non-empty result means Claude asked for a tool, since such an entry carries the `toolUse` key.